At an online tutoring company, an administrator copies Claude spending figures into a spreadsheet every Friday. She wants a script that gathers usage and cost numbers for the whole organization and labels the report with details of the organization it belongs to.

Two additions to Claude Platform, both released on August 18, 2025, cover this. The Usage and Cost API lets administrators monitor their organization's usage and cost data programmatically, which replaces the weekly copying. On the same day, the Admin API gained a new endpoint for retrieving organization information. Her script can take the usage and cost figures from the Usage and Cost API and call the Admin API endpoint to learn about the organization itself.